# Design note: why the `description` of an Agent Skill matters so much

Every Agent Skill has a `SKILL.md` file with two kinds of content. The frontmatter carries a `name` and a `description`. The body, below the frontmatter, carries the instructions that the agent follows when the skill activates. An agent reads these parts at different moments, and that timing determines what an author should put in each.

Agent Skills use progressive disclosure, which runs through three stages: discovery, activation and execution. Its purpose is to let an agent access many skills without loading all of their instructions up front.

Discovery takes place when a chat session starts. The agent scans the default skill directories and reads only each skill's `name` and `description`. That is just enough to know when a skill might be relevant, and the body is still unread at this point.

The `description` is therefore how the agent decides whether to activate a skill. Its job is to tell the agent when to use the skill. The frontmatter of a dice-rolling skill shows the pattern:

```markdown
---
name: roll-dice
description: Roll dice using a random number generator. Use when asked to roll a die (d6, d20, etc.), roll dice, or generate a random dice roll.
---
```

The first sentence states what the skill does, and the second lists the requests that call for it. The terminal command that produces the roll belongs in the body, which reaches the agent's context after a request has matched the description.

For an author, the division is as follows: information about when to use the skill goes in the `description`, and information about how to do the task goes in the body.